On his first morning at a new job, Kofi, a backend developer, sends Claude Code a prompt and gets this back instead of an answer:

```
In order to access this model, your organization or workspace must have data retention enabled.
```

His employer has Zero Data Retention (ZDR) enabled for Claude Code on Claude for Enterprise, and the selected model is one that requires data retention. Claude Opus 5.6, the default on most plans, is such a Covered Model unless Anthropic has confirmed the organization's eligibility and any required terms are accepted. The fix is to switch to Opus 5.5, which is available under ZDR:

```
/model claude-opus-5-5
```

If the message comes back later, Kofi has to change the model in the place where it was set.